**Q: Our plugins are on a self-hosted git server. I assume I set the type to "url" and embed a token in the address, as I would in a script?**

Neither part is right for Claude Desktop on 3P. Every plugin marketplace entry requires `source`, which has three values. `"github"` goes with `repo`, written as `owner/name`. `"git"` is for any other git host, which is your case. `"url"` is for a marketplace hosted over HTTPS as static files.

The `url` field holds either the HTTPS clone URL or the address of `marketplace.json`. Leave out credentials, any query string, and any `user@` before the host name. Authentication is set separately with `credentialKind`.

```json
{
  "source": "git",
  "url": "https://git.acme.example.com/it/claude-plugins.git",
  "credentialKind": "userGit"
}
```

With `"userGit"`, devices need Git installed.